**Q: I'm new to plugins, so forgive the basic question. With CoSens added, how is Claude supposed to pick up earlier decisions about my project when we begin something big?**

That is the job of the recall skill in the CoSens plugin for Claude. It tells Claude to retrieve durable context from cosens before substantial work, and its description names three kinds: project context, user context and decision context. The timing it gives is ahead of the work, and specifically ahead of substantial work. Recall is the retrieval side of the plugin. Two other CoSens skills put material in: remember saves short items with `memory_write`, and document uploads authorized long files with `document_upload`.